**I listed only one folder in my MCP server's settings, so it can't see the rest of my disk, right?**

Not necessarily. A configuration-level allowlist is a cooperative boundary: a well-behaved Model Context Protocol (MCP) server respects it, but nothing in the protocol stops a malicious or compromised one from reading whatever its process can reach. On your own machine, run third-party MCP servers isolated in a container, sandbox or VM rather than as bare processes. Limit filesystem access to specific directories, never your home directory, and make it read-only where possible. Isolation supplies the enforcement, because the allowed directory becomes the only filesystem the server can see. The stdio transport works unchanged with a container, such as one run with Docker or Podman.